A Model Context Protocol (MCP) client on version 2026-07-28 can request a notification type that the server does not support, such as `promptsListChanged` from a server that has no prompts. The server then drops that type from the set that it reports back when acknowledging the `subscriptions/listen` subscription. What remains is the portion of the client's request that the server supports and agreed to honor. To see this set, the client reads the `notifications` field (a `SubscriptionFilter`) in the `notifications/subscriptions/acknowledged` notification.